`limited` networking on an environment adds a condition to session creation in Claude Managed Agents (beta). The host of every Model Context Protocol (MCP) server declared on the agent is checked against the environment's networking, and a host that is absent from `allowed_hosts` (Java, PHP: `allowedHosts`; C#, Go: `AllowedHosts`) makes creation fail with a 400 error. The check is off when the environment's networking sets `allow_mcp_servers` to `true`.